During review of a property listing generator, a colleague spots this shortcut in the Python handler for Managed Agents events:

```python
if event["stop_details"] is None:
    publish_listing()
```

The author reasoned that empty details mean a clean finish. That inference runs the wrong way. In Managed Agents (beta on the Claude API and Claude Platform on AWS), a turn that a safety classifier refuses ends with a `session.status_idle` event. `stop_details` on that event is `null` for every turn that wasn't refused, but it can be `null` for a refused turn too. An empty value is compatible with both outcomes.

The handler has to look at `stop_reason.type` as well, and hold the listing back when it is `"refusal"`. When `stop_details` is present, its `type` needs the same test, because a refused turn can report `stop_reason.type` as `"end_turn"`.